**Do I still need "no bullets, no bold" rules?**

*Claude overdoes markdown, so my chat prompt bans lists and bold. I should keep that for Claude Fable 5.1, right?*

No. Overusing bullets and bold was a habit of earlier models. Claude Fable 5.1 leans the other way, with less bold and a lower tendency to use headers, lists or quotation marks. Delete the anti-formatting language from your Claude API prompt, or swap in a rule that says when formatting fits:

```text
Use lists and bullet points when asked to, or when the content is multifaceted enough that they help with clarity. If the person explicitly requests minimal formatting, always format your responses without bullet points, headers, lists, or bold emphasis, as requested. In conversational, personal, or emotional exchanges, keep to plain prose.
```